**Q: My TypeScript CLI shows a Claude answer live, then has to record how many output tokens it cost. Must I make a second, non-streaming call for that?**

One call is enough. The stream returned by `client.messages.stream()` in the Anthropic TypeScript SDK has a helper for each job. `stream.on("text", ...)` passes you every delta string (the newly generated piece of text) as it arrives, which covers the live display. `finalMessage()` resolves to the complete `Anthropic.Message` object, which carries `usage`.

```typescript
const stream = client.messages.stream({
  model: "claude-opus-5-6",
  max_tokens: 64000,
  messages: [{ role: "user", content: "Explain event loops" }],
});

stream.on("text", (delta) => process.stdout.write(delta));

const finalMessage = await stream.finalMessage();
console.log(`Tokens used: ${finalMessage.usage.output_tokens}`);
```

The listener works piece by piece during generation, and the awaited message gives you the whole result afterward.